Tomás grew up in a state where spouses' property follows special rules, and he is building a study calendar. He cannot tell whether that topic deserves a week or nothing at all.

The `bar-prep-questions` skill in the Law Student plugin of Anthropic's claude-for-legal repository ties the answer to the exam being taken. It names nine community property states: California, Texas, Arizona, Nevada, New Mexico, Washington, Idaho, Louisiana and Wisconsin. It then notes that community property is tested on state-specific essays in California but is irrelevant on a pure UBE exam. A pure UBE jurisdiction gives the Uniform Bar Exam under one set of rules, with no state-specific content tested.

If Tomás sits for California, the topic belongs on his calendar. If he sits in a pure UBE jurisdiction, the skill's account gives it no place there.